A developer who asks to cut Claude API costs in one directory gets a review limited to that directory. Another who asks only to reduce the bill, pointing at nothing in particular, gets a review of all Claude API call sites: the code that builds requests, the loops that run agents, and the jobs that run in batch. What the request names, or fails to name, decides this boundary, which the `/claude-api cost-optimize` workflow calls the scope and sets in Step 0.